`/skill-doctor` is the command that the upkeep step (Step 5) of Anthropic's single-agent-loop-kit lists first for keeping an agent's skill library healthy.

```
/skill-doctor
```

The kit describes it as showing two things about each skill: what the skill costs in context and how often it is used. The action that follows from this output is to remove the skills that nobody loads.